Translating a whole novel in one go is the goal of an indie audiobook service that runs on Claude Opus 4.6. Its prototype sends one request and waits for the complete text to come back in a single piece.

The sizes can work. Claude Opus 4.6, an older Opus, has a 1M context window for the manuscript and up to 128K max output tokens for the reply. The catch is that large outputs on Claude Opus 4.6 require streaming, where the response is delivered incrementally as it is generated. The prototype must switch to a streaming request and assemble the text as it arrives, and any translation longer than 128K tokens has to be split across requests.

For reasoning about tricky passages, Claude Opus 4.6 supports adaptive thinking, which is the recommended mode:

```
thinking: {type: "adaptive"}
```